A home-made router in a grant-writing tool picks a Claude model per request by estimated cost, and it prices all reused prompt text at one tenth of the input rate. Its estimates for some models come out too high.

The fault is the single multiplier. The price of a prompt cache read, meaning input served from the prompt cache, depends on the model. It is 2.5% of the base input price on Claude Fable 5.2, Claude Mythos 5.2, Claude Fable 5.1, and Claude Mythos 5.1. It is 5% on Claude Opus 5.6, Claude Opus 5.5, Claude Sonnet 5.6, and Claude Sonnet 5.5, and 10% on other models.

The router needs a rate per model. Per million tokens, a read is then $0.20 on Fable 5.2 ($8 base), $0.20 on Opus 5.6 ($4 base), and $0.10 on Sonnet 5.6 ($2 base).